Each weekday a production clerk at a furniture factory arrives early, opens the same handful of spreadsheets and copies figures into the page that managers read at the start of the day. His supervisor wonders whether that job could be handed off.

The `daily-production-report` skill in the Claude for Manufacturing plugin was written for this chore. According to its skill file, every plant runs a morning production meeting, and somebody spends 60 to 90 minutes before it "assembling the same report by hand out of the same four or five exports." The file then states: "This is that report."

The skill builds it from a consolidated dataset prepared by the `data-consolidate` skill, together with the plant's plan, output and downtime exports. The time estimate is the skill file's own claim about plants in general.